**Q: Two admin questions about Claude for Government: can I see exactly what I'm changing when I edit Organization instructions, and can I see token counts for the tenant?**

Release 2026.12.11.1 of Claude for Government covered both. It added a view of the lines and words that change in **Organization instructions** on the **Config** page. The view is shown in two places: while you edit, and in **Preview impact**. For token counts, the same release added **Input tokens** and **Output tokens** columns to the tables on the tenant portal's **Analytics** page, so input and output appear as separate figures.